**New to this. Do I need to install tmux before I can use agent teams in Claude Code?**

Only if you want split panes and don't use iTerm2. Agent teams, an experimental feature enabled with `CLAUDE_CODE_EXPERIMENTAL_AGENT_TEAMS=1`, default to in-process mode, which works in any terminal and shows teammates in the agent panel below the prompt input. Split-pane mode, where you switch to a teammate's pane to see its output, requires tmux or iTerm2. On macOS, Linux or WSL, check that tmux is in your PATH:

```bash
which tmux
```

For iTerm2, the `it2` CLI must be installed and the Python API enabled in iTerm2 preferences.